Web search throttling in the Message Batches API limits the pace of search requests for each organization. Its purpose is to protect capacity that is shared. The practical effect for developers using Claude's web search tool in batches is on timing: a large batch that triggers many searches might need more time to finish.